**The Claude Tag version setting: New and Inherit**

The **Claude Tag version** setting, set to **New**, clears the notice that the legacy Claude in Slack bot is retired effective October 5, 2026. It sits on the **Advanced** tab of a channel's page and of a workspace's page at `claude.ai/admin-settings/claude-tag`. Check the channel's page first, then its workspace's page. **Inherit** works only when the workspace, or the **Slack** page above it, is set to **New**. After the change, the next mention in the channel gets a reply from Claude.